**I added `policyHelper` to our managed settings on claude.ai and Claude Code ignores it. Typo, or something else?**

The location is the problem. Some Claude Code settings are restricted to OS-level policy sources, and server-managed settings, the ones edited on claude.ai by Teams and Enterprise Owners, don't honor them. Both `policyHelper` and `wslInheritsWindowsSettings` fall in this group. Deploy them through MDM (device management) or a system `managed-settings.json` file.

Moving `policyHelper` there comes with a condition: it runs only when its source is the one selected under precedence within the managed tier. By default Claude Code selects one managed source by rank, and server-managed settings rank above endpoint-managed ones such as MDM. Running `/status` shows which managed source is active.